**Size-based, structure-based and semantic-based chunking**

Size-based, structure-based and semantic-based chunking are the three primary strategies for splitting text into pieces (chunks) in a RAG (Retrieval Augmented Generation) pipeline, including one that uses Claude on Google Cloud's Vertex AI.

- Size-based chunking divides text into strings of equal length.
- Structure-based chunking splits on document structure: headers, paragraphs or sections.
- Semantic-based chunking groups related sentences or sections using NLP (natural language processing) techniques.

Each of the three has distinct advantages and trade-offs.